**Testing an MCP App in Claude on the Free plan**

A paid subscription is not needed to try an MCP App, the interactive UI of a Model Context Protocol server, in Claude. Someone on the Free plan can add one server by URL, and one is the maximum for that plan. The feature involved is the custom connector, which every Claude plan includes and which is where the server's public `/mcp` address gets entered.